Loading whole fetched pages into context spends tokens on material that may have nothing to do with the question. On Claude 4.6 and later models, and on Claude Mythos Preview, Claude can cut that cost without lowering response quality by writing and running code that strips out irrelevant content first. The Claude Platform web fetch tool calls this dynamic filtering, and versions from `web_fetch_20260209` onward, including the latest `web_fetch_20260318`, support it.